**List Bundle Domains and Get Bundle Domain (Claude Tag API, beta)**

List Bundle Domains is the read endpoint in the beta Claude Tag organization API that returns the hosts a Bundle allows or blocks. A Bundle is a set of grants, such as Plugins, repositories, credentials and domains, that can be attached to Slack channels or workspaces. The results are ordered newest first by `created_at`. Its companion, Get Bundle Domain, returns a single Bundle Domain by identifier.

```http
GET /v1/organizations/claude_tag/bundles/{bundle_id}/domains
GET /v1/organizations/claude_tag/bundles/{bundle_id}/domains/{domain_id}
```